Sofia, a freelance web developer, reviews every change to a client's repository. If Claude Code is going to suggest new project notes, she wants to see which file is affected, what the new text is, and the reason for it.

The fourth step of `/revise-claude-md`, a command in the claude-md-management plugin from Anthropic's claude-plugins-official repository, gives Claude a template to use for each proposed addition to CLAUDE.md, the project memory file:

````
### Update: ./CLAUDE.md

**Why:** [one-line reason]

```diff
+ [the addition - keep it brief]
```
````

The heading names the file, the **Why:** line gives a one-line reason, and the `diff` code block shows the brief added line prefixed with `+`. Sofia sees these proposals before the final step, in which Claude is told to ask whether she wants them applied.